Who must approve an outgoing cease-and-desist letter, and which escalations fire automatically, are things a user should see plainly before the letter is finalized. Claude is told to read the approver from the C&D row of `## Enforcement posture → Approval matrix` in the practice profile, collect the automatic escalations, and display the two clearly at the pre-delivery gate. That instruction comes from the `cease-desist` skill of Anthropic's IP Counsel plugin (`ip-legal`), in the GitHub repository `anthropics/claude-for-legal`.